**Questions about access errors in the Safety Cases API**

*My request to list Safety Cases returns 404. Where do I start?*
On a list request, a 404 is handled like a 401 or a 403. Review each step for getting access to the Safety Cases API and verify that your setup matches it.

*A message read, meaning a request to read a flagged message, returns 403 on Claude Platform on AWS. What should I check?*
Go through the steps for getting access one at a time. The same answer holds on Claude Models on Google Cloud (Anthropic managed).

*Is the 403 fix different on Claude Platform?*
Yes. There the read needs an access token for flagged messages with the `flagged_messages:read` scope, and the token's user or service account must have the admin role. If `ANTHROPIC_API_KEY` or `ANTHROPIC_AUTH_TOKEN` contains another credential, unset it. Organizations that use an IP allowlist must also send the request from a listed address.

*What if all of my message reads return 404?*
Compare them with the limits on message reads, wait, and try again. On Claude Platform, also make sure that you aren't sending a Developer API key, which returns this error.

*When is it time to involve Anthropic?*
Contact your Anthropic account team when the 404 errors on every message read continue. Message reads may not have been turned on for your organization by Anthropic, or Anthropic's approval for your organization to turn off Anthropic Human Review may no longer be in place.